**I just added a supported model to our gateway's list. I assume everyone has to log out of Claude for Outlook and back in to see it?**

No, and you should avoid that, because logging out deletes saved Outlook conversations. On an LLM gateway with `gateway_api_format: anthropic`, the add-in reads the gateway's model list every time the pane loads. Ask each user to close the Claude pane, select an email, and select the Claude button again. If the gateway now lists the model and the model menu is still missing, the user should restart Outlook, or reload the page when using Outlook on the web.